A developer building a sales assistant on Claude Managed Agents keeps everything as files and wonders where the CRM token goes. He considers pasting it into `vaults/team.yaml`.

It does not belong there. `ant apply` (Anthropic CLI, `ant` 2.18.0 or later) manages a vault as a container only. The file holds `display_name`, plus `metadata` if wanted, and it creates and renames the vault:

```yaml
# vaults/team.yaml
display_name: Sales team
```

Credentials are added separately, with `ant beta:vaults:credentials create` or an SDK. `ant apply` never reads or diffs them, so a plan shows nothing about the secrets inside.

Cleanup needs care. Removing a vault with `--prune` archives it, and archiving purges its secrets, even though those secrets never appeared in any file. A coding agent running `ant apply` for him should never add `--prune` on its own.